**`agent.thinking` carries no text**

The `agent.thinking` event in Claude Managed Agents (beta) has no text for a client to display. On some models, Claude Opus 5.5 included, it can arrive where an `agent.message` event was expected: longer text that the agent writes between tool calls might not reach your client. Applications that show these between-call notes to users as progress updates should prompt the agent to hold each one to a short sentence. Check this behavior before updating an agent to such a model.